**One row for the whole week instead of seven**

A request for September 1 to 8 grouped by model gave daily buckets on Claude's legacy Usage and Cost API even with no bucket parameter, since `bucket_width` defaulted to `1d`. Sent to the beta Usage and Cost Analytics API without a bucket setting, the same query returns whole-range totals per model. The usage endpoint still offers `1m`, `1h` and `1d`, and the new cost endpoint accepts `1m` and `1h` buckets too, along with all filters. To get days back, set the renamed parameter explicitly: `time_bucket_width=1d`.